**We have 14 connectors on one client ID and I work in a project workspace. One submission from there?**

**Answer:** Two problems. First, a review request for sign-up from your connector (the beta **Continue with Claude** dialog box) fails from any Claude Console workspace except your organization's default workspace, so switch to that. Second, one request covers up to 10 connectors whose servers use the app's client ID, so 14 won't fit. An earlier connector request counts as an open review, and you usually submit when none is open.

To begin, click **Submit for review** under **Connectors** on the OAuth app's **Settings** tab. The Console might also let you submit connectors with the app's own review. Some changes and data settings block or cancel a request.